**Is `default` in the Claude Managed Agents trace URL a fixed word, or does it change per account? I'm printing the link from Rust.**

It depends on the API key's workspace. After you create a session with the Anthropic Rust SDK's beta method, this prints the link to that session's trace:

```rust
let session = client.beta().sessions().create(params).await?;
println!("Trace: https://platform.claude.com/workspaces/default/agents/sessions/{}", session.id);
```

The segment after `/workspaces/` names the workspace. Leave it as `default` when your API key is in the Default workspace. When the key belongs to any other workspace, put that workspace's ID in place of `default`. The last segment is the session's ID, which you read from `session.id` on the value that `create` returns.